**`allow_on_chats_and_sessions`**

`allow_on_chats_and_sessions` is a field shown for a tag key in List Project Tag Keys on Claude Platform. When it is `true`, members can add that tag to chats and sessions. Java and PHP name it `allowOnChatsAndSessions`, and C# and Go name it `AllowOnChatsAndSessions`. Calling List Project Tag Keys takes an Enterprise Admin API key with the `read:project_tags` scope. Chat and session tags can be included in Usage and Cost Analytics API reports through `claude_apps`, in the beta with the header `analytics-usage-cost-2026-08-24`.